**Gap analysis in the claude-for-legal worker-classification skill**

The gap analysis is what the worker-classification skill in Anthropic's claude-for-legal repository calls its most important output. It sets the structure the user intends against what the researched tests say the proposed arrangement actually is, opening with two lines:

```
Intended structure: [what they said they want]
What the facts suggest: [what the researched tests say this actually is]
```

Each factor then gets a mark. 🔴 is a conflict that poses significant misclassification risk, backed by specific test language and a cite. 🟡 is a weaker point, not disqualifying alone but riskier in combination with other factors. ✅ supports the intended classification.